Web pages and dashboards built by employees at the product analytics company Pendo get deployed, shared internally and kept in use, which sets them apart from one-off analyses, Zain Lakhani said. Lakhani, Pendo's Chief AI Officer, also reported a finding about quality. For presentations and internal tools, Pendo saw that one option gave higher fidelity outputs than the alternatives, and that option was Claude Code.